"Always allow" and "Needs approval" are connector permissions that custom roles carry on Claude Enterprise, where those roles control connectors (links from Claude Cowork to tools such as Slack) per group. Roles that were already in place were set to "Always allow" on every connector, so nothing changes until an admin narrows a role, and each role's Connectors tab should be checked. A newly created role starts at "Needs approval", meaning that members confirm each call. Users on a built-in role see every connector enabled org-wide, subject to the organization's tool policies for each connector.